**I'm new to plugin commands and my review command hands back one long jumble of findings. How does the sample review command get a ranked list instead?**

It asks for one explicitly. The final phase of `complete-review.md`, an example command in the plugin-dev command-development skill for Claude Code, requests action items in three priority levels:

```markdown
**Phase 5: Recommendations**
Generate prioritized action items:
1. Critical issues (must fix)
2. Important improvements (should fix)
3. Nice-to-have enhancements (could fix)

Include specific file locations and suggested changes for each item.
```

Critical issues are labeled must fix, important improvements are should fix, and nice-to-have enhancements are could fix. The closing line applies to all three levels: every item is to name specific file locations and come with suggested changes. "Prioritized outputs" is one of the key features listed for this example.